Students in an online guitar class switch their cameras on, but the instructor never sees them. Marco, who maintains the site, needs tiles to appear when a camera starts and to be cleaned up when it stops or the student leaves.

In the Zoom Video SDK for Web, the `peer-video-state-change` event carries `action` ('Start' or 'Stop') and `userId`. As the partner-built Zoom plugin's web reference shows, on 'Start' the app attaches the video and appends the returned element to a container; otherwise it detaches. When `user-removed` fires, the app cleans up the departed person's video element. Here `stream` is the media stream from `client.getMediaStream()`.

```javascript
client.on('peer-video-state-change', async (payload) => {
  const { action, userId } = payload;
  if (action === 'Start') {
    const element = await stream.attachVideo(userId, VideoQuality.Video_360P);
    container.appendChild(element);
  } else {
    await stream.detachVideo(userId);
  }
});

client.on('user-removed', (payload) => {
  stream.detachVideo(payload.userId);
});
```